**No delete call for workspaces in the Anthropic TypeScript SDK: archiving**

A developer searching for a way to delete an organization's workspace will not find one on the beta resource `client.beta.organization.workspaces`, whose methods are `create`, `retrieve`, `update`, `list` and `archive`. What the Anthropic TypeScript SDK does offer is archiving, done by a POST to `/v1/organizations/workspaces/{workspace_id}/archive` that answers with a `BetaWorkspace`. The method for it is `archive`, and the workspace ID is its first argument.

```ts
client.beta.organization.workspaces.archive(workspaceID, { ...params }) // BetaWorkspace
```